**Detecting an artifact listing cut short by its limit**

A listing of artifacts in the TypeScript Agent SDK can stop before it covers everything, because the request carries a limit. When additional artifacts exist past that limit, the result sets `truncated`. The rows that were returned sit in an array called `artifacts`, where `title` and `url` are always filled in, while the `updatedAt` and `lastViewedAt` strings are optional. There is no top-level `url` or `path` here, as those describe a publish. This is the list branch of `ArtifactOutput`, produced by the list action of the `Artifact` tool.